One test tool call may not be enough when a Claude Enterprise MCP tunnel already exists and you are verifying a further install of it with Docker Compose. The goal is to see success recorded by that specific install. Keep repeating the call in claude.ai until a line with status `200` or `202` and the text `request completed` turns up in the log of that install's own proxy, `mcp-proxy`.